**The `plugins` array in a Claude Code marketplace**

The `plugins` array in `.claude-plugin/marketplace.json` is the list of everything a Claude Code plugin marketplace distributes. Each plugin takes up exactly one object in it, called a plugin entry. An owner who already lists one plugin and wants to offer another writes a second object next to the first, as in this array:

```json
"plugins": [
  { "name": "my-first-plugin", "source": "./plugins/my-first-plugin" },
  { "name": "my-second-plugin", "source": "./plugins/my-second-plugin" }
]
```